**Briefing: the as-tool example run in single-agent-loop-kit**

The GitHub repository anthropics/single-agent-loop-kit keeps two real recorded runs of its support-desk example. The second one lives in `examples/support-desk/example-run/as-tool/`. It measures a fresh baseline, meaning the system as it started, against a variant called v1, in which the `diagnostics` subagent is called as a tool. Its README advises reading it only after your own audit, because the plan stored there gives away the verdicts on the subagents.

*When and how.* The run took place on 2026-10-09 with `KIT_MODEL=claude-opus-5` and had no harness errors. Baseline and v1 each got two reps (repetitions) of every task. The eval had seventeen tasks at the time, t01 to t17, and the run is scored on those, so each variant has 34 graded rows and 34 traces. The eval has nineteen tasks now.

*Who did the work.* Claude Code worked from the kit's runbook prompt with one difference. The person asked for a single change, `diagnostics` called as a tool (step 4), in place of the returns fold, which was the change made in the first example run. Claude Code did not see `ANSWER-KEY.md`, `single_loop/` or that first run.

*What was touched afterwards.* One edit followed the run: the measured results, and the findings drawn from them, were taken out of the write-up and out of `plan/PLAN.md`. The results, traces, `run.json` files and diff are as the run left them. All 84 scored rows were regraded from their traces on 2026-10-09 with the grader as it stood that day. That grader is stricter about extra writes than the one the run used, and no grade changed.